Users of a Claude-powered coding-interview practice bot complain about slow replies. The team agrees to cut latency without hurting answer quality, yet the first suggestion from their review subagent is to make explanations longer. Nobody had told it what the round was for.

In eval hill-climbing (`/claude-api hillclimb`), the analyzer is the subagent that studies train-split transcripts and proposes a change, and its brief always includes three pieces of context. It is told which metric this round is targeting. It gets the scope and off-limits list agreed with the user. It also gets the current version of the artifact being iterated on, such as the prompt. On round 1, the target is the goal agreed up front together with the guardrail metrics that must hold. For this bot, that means latency as the target and quality as the guardrail.